On a whiteboard, the architect of a used-car marketplace sketches two pieces: a bulk job that rewrites thousands of listings together, and a startup check that asks which models exist. She hopes that picking Anthropic hosting in Azure will unlock both.

Those pieces correspond to the Message Batches API and the Models API, and Claude in Microsoft Foundry supports neither. Changing the hosting option does not help. Whether a deployment is hosted on Azure or on Anthropic, Foundry also has no Claude Managed Agents, Advisor tool, Admin API, or Compliance API.

Most Claude features do work on Foundry. For anything else on the whiteboard, she can open that feature's page and read its **Availability** section, which shows whether Foundry supports the feature and under which hosting option. The Features overview lists Claude's features.